Hannah, a platform engineer, supports developers who run Claude Code through Amazon Bedrock. One of them asks whether he can keep a local session going from his phone during his commute, as a friend at another company does.

The friend's feature is Claude Code Remote Control, which connects claude.ai/code or the Claude mobile app to a session running on the developer's machine. Hannah has to say no for this setup. Remote Control is not available when Claude Code uses Amazon Bedrock, Google Cloud's Agent Platform or Microsoft Foundry. It is also unavailable to anyone who signs in through an enterprise Claude apps gateway.

Moving the team among those options would not help. Remote Control needs a sign-in through claude.ai, done by running `claude` and using `/login`, on a Pro, Max, Ultra, Team or Enterprise plan.